A proxy in a Claude Enterprise MCP tunnel, possibly one on an added host, might keep serving a certificate from a certificate authority (CA) that your team introduced and then backed away from. When that could be happening, the newer CA's fingerprint belongs among the CAs that the engineer hands to the Owner during the tunnel check. This is the case for teams that went back to the old CA, handled in the step "Add any other CA that a proxy might still serve."